**Quick diagnostics in the Zoom RTMS troubleshooting guide**

The RTMS skill in the partner-built Zoom Plugin for Claude, kept in the GitHub repository anthropics/knowledge-work-plugins, includes a troubleshooting guide for Zoom RTMS. Its quick diagnostics pair five symptoms with a likely cause and a fix. A failed connection points to an invalid signature, so check signature generation. Duplicate connections point to a slow webhook response, so respond 200 immediately. No data suggests a wrong media type, so check the `media_type` bitmask. A connection that closes suggests a missing heartbeat, so respond to `msg_type` 12. A segmentation fault suggests old Node.js, so upgrade to 20.3.0+.